**I'm new to Allotrope and converting plate reader data. I assumed the well position and plate barcode just sit next to the absorbance reading. Is that right?**

No, they belong one level down. According to the Field Classification Guide in the bio-research plugin's instrument-data-to-allotrope skill, anything about the sample being measured goes in the Allotrope Simple Model (ASM) `sample document`. Sample ID, name and batch go there directly. Well position becomes its `location identifier`, and the plate barcode becomes its `well plate identifier`. Source and destination locations also go in the `sample document`, with prefixes such as `source well location identifier`. For a plate reader record:

```json
{
  "measurement identifier": "TEST_001",
  "sample document": {
    "sample identifier": "Sample_A",
    "location identifier": "A1",
    "well plate identifier": "96WP001"
  },
  "absorbance": {"value": 0.5, "unit": "(unitless)"}
}
```